**Which Xcode do I need for iPhone Duo testing in Claude Code Desktop?**

*I have Xcode 26.4 and 27.1 side by side. No Duo shows up. What am I missing?*

The iPhone Duo simulator ships with the iOS simulator runtime for Xcode 27.1 or later; for Xcode 27.1, that is the iOS 27.1 runtime. If you lack the runtime, download it from Xcode's Components settings.

With several Xcode installs, the iOS Simulator pane (public beta, macOS) uses whichever one `xcode-select` points at, and that must be Xcode 27.1 or later. Check the current selection in Terminal:

```bash
xcode-select -p
```

If it prints your 26.4 install, run `sudo xcode-select -s` with the path to the newer Xcode, then quit and reopen Claude Desktop. You also need Claude Desktop v4.29.0 or later.